After a hard analysis question uses up `max_tokens` on thinking alone, a developer may want Claude to keep going with the reasoning it had under way. A higher limit or lower effort, the setting for how deeply Claude thinks, can prevent the cutoff. Carrying that very reasoning into a further request takes a separate Claude Platform feature, which is in beta and is called Resumable Messages.